To narrow the Claude Compliance API Activity Feed (`GET /v1/compliance/activities`) to particular kinds of activity, supply the strings that name those kinds. A string such as `claude_chat_created`, of the sort mentioned in troubleshooting steps for not-found errors, is a valid filter value. The filter that accepts these strings is `activity_types[]`.